Both of the risk levels below, which risk detection assigns to sessions in self-hosted Claude Managed Agents, call for review. A session's level depends on what the agent did and how far it got.

| Level | What happened in the session |
|---|---|
| High risk | The agent did something risky, found a way to do it, or attempted to. |
| Medium risk | The agent tried to do something risky but was blocked. |